A community theater's box-office assistant builds a sample ticket sales dataset, and the manager then types, "What was the total revenue?" The developer's workaround pastes the whole dataset into the second prompt.

Container reuse makes the paste unnecessary. An Agent Skill does its work in a code execution container, and that container's ID carries the execution state between Claude Messages API requests. The follow-up needs three things: the earlier ID, the `skills` list again, and the code execution tool again. In the Python SDK, with `response1` as the first reply:

```python
messages = [
    {"role": "user", "content": "Create a sample ticket sales dataset and analyze it"},
    {
        "role": "assistant",
        "content": "\n".join(
            block.text for block in response1.content if block.type == "text"
        ),
    },
    {"role": "user", "content": "What was the total revenue?"},
]

response2 = client.messages.create(
    model="claude-opus-5-6",
    max_tokens=4096,
    container={
        "id": response1.container.id,
        "skills": [{"type": "anthropic", "skill_id": "xlsx", "version": "latest"}],
    },
    messages=messages,
    tools=[{"type": "code_execution_20250825", "name": "code_execution"}],
)
```

The history carries the assistant's text, and the container holds the work.